Sailors using a marine-weather briefing app expect every report to open with wind direction. The developer guaranteed this by writing the first words of Claude's answer himself, and he also required a call to his forecast function on each turn.

Neither technique works on Claude Fable 5.2 or Claude Mythos 5.2 through the Messages API. Supplying the start of the assistant message is called prefill, and it returns a 400 error. The replacement is an instruction in the system prompt:

```text
Begin every briefing with the wind direction, with no introduction before it.
```

For tool choice, the two models accept `{type: "auto"}`, which is the default, and `{type: "none"}`. Forcing a call with `{type: "any"}` or `{type: "tool", name: "..."}` returns a 400 error, so he leaves tool choice on `{type: "auto"}`. Both restrictions are unchanged from Claude Fable 5.1.